`components` and `created_by` are two nested fields in the example response of the Claude API's Get Plugin Version endpoint (Plugins API, Claude Enterprise organizations only). `components` is an array whose entries have `name`, `description` and `type`. `created_by` is an object with `type`, `user_id` and `email_address`. The example values are:

```json
{
  "components": [
    {
      "description": "description",
      "name": "review-pr",
      "type": "skill"
    }
  ],
  "created_by": {
    "email_address": "user@example.com",
    "type": "user_actor",
    "user_id": "user_01WxYzAbCdEfGhJkMnPqRsTu"
  }
}
```